# Troubleshooting the browser toolset entry in the Claude Messages API

These checks apply to `browser_toolset_20260801`, the entry in the `tools` array of `POST /v1/messages` that declares the browser tool family. The operations in the family are called members.

**The entry includes a `name` or a top-level `defer_loading`.** The browser toolset has no `name`. Its fields are `type` plus the optional `cache_control` and `configs`. Settings for individual members belong inside `configs`, under the member's name.

**`defer_loading` is set on only one member.** Consider this entry:

```json
{
  "type": "browser_toolset_20260801",
  "configs": { "navigate": { "defer_loading": true } }
}
```

The per-member `defer_loading` setting, an optional boolean or null, defers loading for that member. It has a constraint: the value must resolve identically on every enabled member of the toolset. Here only `navigate` has an override and the rest fall back to their defaults, so nothing in the entry ensures that the values match. Either remove the override or give all enabled members the same value. An arrangement in which some enabled members are deferred and others are not breaks the rule.

**`defer_loading` was used to remove a member.** Deferring is not the same as withholding. The setting that takes a member out of the schema served to the model is `enabled`. To withhold the `type` member, for example, use:

```json
{"type": "browser_toolset_20260801", "configs": {"type": {"enabled": false}}}
```

**Disabling one member did not change the others.** That is expected. In the entry above, only `type` is affected, and every member without a key in `configs` stays at its defaults.